**Q: I see Claude on AWS, Google Cloud and Azure. Who actually bills me, and where do I find the prices?**

That depends on who operates the platform. Amazon Bedrock and Claude Models on Google Cloud (Google managed) are partner-operated: the cloud provider invoices you, and its own pricing page holds the official prices. For Bedrock that is https://aws.amazon.com/bedrock/pricing/, and for the Google-managed offering it is https://cloud.google.com/vertex-ai/generative-ai/pricing#claude-models.

Three other offerings are operated by Anthropic and billed through a marketplace: Claude Platform on AWS, Claude Models on Google Cloud (Anthropic managed), and Claude in Microsoft Foundry. AWS and Google Cloud each appear in both groups, so check the exact product name before you look up a price.